The rollout at a recipe-translation service stalled on its last command. Helm stopped with a conflict over `.spec.replicas` while an engineer was applying new sandbox settings for self-hosted Claude Managed Agents on Kubernetes. Earlier in the install, he had scaled the dispatcher to zero replicas to remove old sandboxes.

The settings turn on the sandboxes' side of the egress gateway, the proxy that stands between sandboxes and the internet. They live in `cma-values.yaml` and take effect through this upgrade:

```bash
helm upgrade cma kubernetes/chart --namespace cma -f cma-values.yaml --wait
```

When the upgrade stops on a conflict over `.spec.replicas`, the fix has two parts. He first scales the dispatcher to one replica:

```bash
kubectl -n cma scale deployment cma-dispatcher --replicas=1
```

He then runs the same `helm upgrade` command again. If no such conflict appears, the upgrade alone applies the settings.